Before his colleagues add an e-signature tool to Claude, an IT administrator at a furniture wholesaler wants to know which outside address it talks to. The tool is Propper, a Claude marketplace plugin for creating, sending and tracking agreements. Under "What's included", the Propper listing shows a connector, the component that links the plugin to a service. That connector is itself named Propper, and it connects to `mcp.propper.ai`. This is the address he writes down in his notes on the plugin. The connector is listed alongside the plugin's skills, such as `agreement-workflows` and `extract-contract-dates`, each of which covers a particular kind of agreement task.